**Signing a memory update with AWS credentials**

An AWS access key ID and secret access key, passed to curl as `--user "$AWS_ACCESS_KEY_ID:$AWS_SECRET_ACCESS_KEY"` alongside `--aws-sigv4 "aws:amz:$AWS_REGION:aws-external-anthropic"`, sign a request that changes a memory in a memory store. The URL is:

```
https://aws-external-anthropic.$AWS_REGION.api.aws/v1/memory_stores/$MEMORY_STORE_ID/memories/$MEMORY_ID
```

Headers in the documented example include `x-amz-security-token: $AWS_SESSION_TOKEN`, `anthropic-workspace-id: $ANTHROPIC_AWS_WORKSPACE_ID`, `anthropic-version: 2026-10-21` and `anthropic-beta: agent-memory-2026-07-22`. This is how the beta Update a Memory endpoint is called on Claude Platform on AWS.